**What Claude Code's auto memory leaves out**

Auto memory, the notes Claude writes for itself across Claude Code sessions, is selective. It skips anything Claude can derive from the codebase, including architecture, file paths, and debugging fixes. It also skips whatever your CLAUDE.md files, the instructions you write yourself, already state. Nor does Claude save a note in every session: it keeps a piece of information when it judges that the information would be useful in a future conversation.